**Is 5 MB the per-image cap for Claude everywhere? That's the number I have in my upload validator.**

That figure is right only for Amazon Bedrock, where the limit is 5 MB per image, measured on the base64-encoded data. Other routes allow more:

| Platform | Maximum size per image |
| --- | --- |
| Claude API | 10 MB (base64-encoded) |
| Claude Models on Google Cloud (Google managed) | 10 MB (base64-encoded) |
| Amazon Bedrock | 5 MB (base64-encoded) |
| claude.ai | 10 MB |

For the three API platforms in the table, have your validator check the encoded size, not the size of the raw file. Total request size is limited separately, so several images that pass one by one can still be too large together.